"The full-screen view is off" is a message from `claude-security --tui`, followed by lines of text. It appears when Node.js is missing or too old, the Claude Security plugin's path contains a `*`, or the view stopped on an error. The scan continues, but a single `Ctrl+C` now stops it. Lines of text with no message have other causes: output is a pipe or file, input is one (with `--yes`), or `TERM` is `dumb` or, on Linux, not set. The fix is to avoid pipes and redirects and, on Linux, to run:

```
export TERM=xterm-256color
```